**Paths around the self-hosted Agent Proxy**

The self-hosted Agent Proxy (public beta) runs in your network between Claude Code sessions in a self-hosted environment and the services they call. It leaves two paths open. It doesn't stop sessions from reaching the Anthropic API directly wherever their egress rule allows it, and it doesn't stop them from reading the secret that a runner starts with. The egress rule determines what a runner's sessions can reach on the network, so limit that rule to the proxy and plan for each remaining path.